# Multi-Component Commands in Claude Code Plugins

A Claude Code plugin can bundle several kinds of components, among them scripts, agents, skills, hooks and templates. The plugin-dev plugin in the anthropics/claude-plugins-official repository includes a command-development skill, and that skill's `plugin-features-reference.md` describes the multi-component plugin command: a single slash command that coordinates several of these components. The reference recommends the pattern for complex workflows that draw on multiple plugin capabilities.

Its example is a code review command. In a command file, `$1` is the first positional argument, `@` references a file, `` !`...` `` executes bash, and `${CLAUDE_PLUGIN_ROOT}` resolves to the absolute path of the plugin directory.

```markdown
---
description: Comprehensive code review workflow
argument-hint: [file-path]
---

File to review: @$1

Execute comprehensive review:

1. **Static Analysis** (via plugin scripts)
   !`node ${CLAUDE_PLUGIN_ROOT}/scripts/lint.js $1`

2. **Deep Review** (via plugin agent)
   Launch the code-reviewer agent for detailed analysis.

3. **Best Practices** (via plugin skill)
   Use the code-standards skill to ensure compliance.

4. **Documentation** (via plugin template)
   Template: @${CLAUDE_PLUGIN_ROOT}/templates/review-report.md

Generate final report combining all outputs.
```

Each of the four steps belongs to a different component. A script performs static analysis, an agent carries out the deep review, a skill checks the file against best practices, and a template supplies the documentation format. The last line asks for all four outputs to be merged into one final report.

This division matches the reference's advice on integrating with plugin components: reference agents for complex tasks, use skills for specialized knowledge, and coordinate with hooks when that is relevant. The review example contains no hook step.

Because such a command relies on other files in the plugin, the reference's advice to document plugin structure applies to it. Authors are told to explain the required files, document the purpose of each script and clarify dependencies. For this command, the files involved are `scripts/lint.js` and `templates/review-report.md`.